Visiting every session in Claude's beta Sessions API takes a plain loop in the Python and TypeScript SDKs: `for session in client.beta.sessions.list()` and `for await (const session of client.beta.sessions.list())`. Other SDKs call a method on the client: Ruby `client.beta.sessions.list.auto_paging_each`, PHP `$client->beta->sessions->list()->pagingEachItem()`, C# `(await client.Beta.Sessions.List()).Paginate()`, Java `client.beta().sessions().list().autoPager()`, and Go `client.Beta.Sessions.ListAutoPaging()`. All seven are the SDK's auto-paginating iterator, which follows `next_page` for you. It cannot step backward, so code that needs the previous page takes `prev_page` from the response and supplies it as `page`.